Laying out a receipt-style printout for a coupon-stacking app, a designer asks which goes on top: Claude's reasoning or its answer.

The layout can follow the stream. In Anthropic's Python example for the Claude API, which calls `claude-opus-5-6` with `thinking={"type": "adaptive", "display": "summarized"}` and prints a label as each block starts, the `thinking` block precedes the `text` block whenever Claude thinks. For a $120 jacket at 25% off with a $15 coupon and 8% tax, the output looks like this, with an illustrative summary:

```text
[thinking]
Compare both orders. Discount first gives $75.00, and coupon first gives $78.75. Add 8% tax to the lower one.
[text]
**Apply the 25% discount first, then the $15 coupon.** You'll pay **$81.00**. ...
```

Claude can also skip thinking. The stream then opens directly with `[text]`, so the printout needs a version with no reasoning area.